# Worked example: pointing Web Search at a remote MCP server in Claude Desktop on 3P

An organization runs Claude Desktop on third-party (3P) and already hosts an MCP server whose search tool is named `search_web`. It wants the app's Web Search tool to use that server instead of the inference provider's search.

**Connecting the server.** The administrator adds it as a remote entry in `managedMcpServers`. A team without its own server could use Amazon Bedrock AgentCore Gateway instead, with the Web Search target enabled and JWT authentication configured through its identity provider. AgentCore is available in commercial AWS regions. In either case, the server's hosting location determines whether search stays inside the organization's boundary.

**Replacing the built-in tool.** The administrator adds one line to the server's entry, using the tool's real name as the value:

```json
"replacesBuiltinTools": { "WebSearch": "search_web" }
```

The `search_web` tool must read the search terms from an argument named `query`.

**Checking for conflicts.** Three conditions matter:

- The mapping works in version 20.24353.0 or later. Devices on earlier versions keep searching through the provider.
- Web Search is off if `disabledBuiltinTools` lists `"WebSearch"`.
- Web Search is also off if the built-in `websearch` server is configured alongside the mapping, so the administrator confirms that no such entry exists.

**Verifying in telemetry.** Every search produces a `tool_result` event in the task or Code session telemetry that goes to the OTLP collector. A remote search server or the built-in server yields an MCP tool event, while provider-side or gateway-side search yields a `WebSearch` event. To see the query text, the administrator adds `toolDetails` to `otlpContentCapture`. Long values are truncated.